An engineer at a wine-education company is about to switch on Resumable Messages, a beta feature of the Claude Messages API under which one turn can span several requests. Her study-guide generator already glues replies together: when one hits the output limit, it saves the text and sends a "please continue" message. She wonders whether that code can stay.

It should be replaced for those requests. With Resumable Messages enabled, a truncated response's `content` omits the incomplete block. Code that concatenates text from `content` across follow-up requests never receives that unfinished piece, so the assembled guide can lose text.

For requests with the beta enabled, she follows the resume-a-turn steps of Resumable Messages when `stop_reason` is `max_tokens`. The "please continue" pattern belongs to requests that leave the feature off.